Keeping a Model Context Protocol (MCP) server inside its granted folders is work that falls to the person who builds the server. A developer who assumes that file access is limited as soon as folders are approved will end up with no enforcement at all. The approved folders are known as roots, and the reason they need hand-written checks is that the MCP SDK has no automatic enforcement of root restrictions.